The `/review-contract` skill in Anthropic's legal plugin gives Claude a checklist for limitation of liability clauses. On the cap, Claude checks the amount (a fixed dollar amount, a multiple of fees, or uncapped), whether it is mutual or applies differently to each party, whether it runs per-claim, per-year or in aggregate, and which liabilities are carved out and left uncapped. On damages, it checks whether consequential, indirect, special or punitive damages are excluded, whether that exclusion is mutual, and what is carved out of the consequential damages exclusion.